**First step when extending EFS or ZDR to your own customers**

You can't tell which requirements apply to a product built on Claude Platform until you know how much freedom its users have. Before you offer your customers Enterprise Frontier Safeguards (EFS), or zero data retention (ZDR) on the certain models where this rule applies, look at every offering separately. Ask whether people can instruct Claude in their own words and whether they can get back whatever they request. Two yeses make the offering promptable. An enforced no on either point makes it non-promptable. That result is the offering's classification, and its requirements follow from it.